# How sec-default stops a person's plugin from loosening a permission verdict

sec-default is a mod, a Claude Code plugin whose behaviour lives in a hooks module, that keeps an organization's controls out of reach of the plugins a person installs. Those plugins run in the user tier, beneath the organization's `prepend` tier and above its `append` tier.

On the `tool.check` event, any hook may answer any verdict. Where sec-default is seated, a person's plugin may tighten a verdict but never loosen one, on any surface. The exception is the plain prompt, an ask that names nothing and that no host answers.

The question is fixed in advance. `tool.check` pins `tool`, `input` and `tool_use_id`, so rules cannot be evaluated on one command while another runs. Rewrites belong to the earlier `tool.call`.

Enforcement takes at most two runs. The first runs the chain as it is and reads `next.trace` for a rewrite by any link that may hold a person's plugin. A rewrite is a more permissive decision, or the same decision under another reason, rule or hook; tightening is not one. A link that never called `next` is measured against a deny. A `prepend` entry beneath sec-default counts too, since neighbouring plugins sharing a worker are listed as one batch under the first member's tier. Without a rewrite, the answer passes.

Otherwise the dispatch is repeated with `next.to(e, "append")`. Only the user tier differs, so a difference in which the chain's answer is not stricter is the user tier's rewrite. That run's deny or ask, the plain prompt apart, is returned whole with the engine's reason, while a person's deny over an ask stands. A refusal becomes a tool result, which a person's plugin may still reword at `session.append`.